**Our Claude Enterprise reporting script needs `read:analytics` plus a couple of Compliance API scopes on one key. Whose account should create it?**

Have the primary owner create it. In a Claude Enterprise organization, two roles can make an Enterprise Admin API key (the credential that programs use to manage and report on the organization), and they have different reach. The primary owner is free to select any scope. An organization owner is held to Compliance API scopes, and only on a key for their own organization. Because your key mixes in `read:analytics`, an organization owner can't build it. If the script needed Compliance API scopes alone for that owner's organization, either role would do.